**Getting Claude Enterprise activity into a security platform**

Before Claude Enterprise activity can reach a supported security platform, someone has to ask the organization's Primary Owner to switch on API access, since that role alone can do it. An access key comes next. With those in place, the team connects its instance to the platform, following a setup guide. That sequence, enable and create a key, then connect, is how a Claude Compliance API integration is set up.